After a workspace has been attached to a CMEK external key config in the Claude API, the config can still be renamed, but its data residency geo and its KMS provider settings are fixed. A single referencing workspace is enough to lock them. In terms of the beta Update External Key endpoint, the field that stays open at all times is `display_name`, and the two fields that lock are `geo` and `provider_config`.